**generate_playback_context(steps)**

`generate_playback_context(steps)` is a sample Python function in Anthropic's May 13, 2026 article "Best practices for computer and browser use with Claude". It takes a list of `WorkflowStep` objects, each a recorded action, and returns a `<demonstration_context>` block for Claude's prompt. The block lists the steps as "Step N: description", built this way:

```python
steps_description = "\n".join(
    f"Step {i+1}: {step.description}"
    for i, step in enumerate(steps)
)
```

It also explains that each screenshot shows the screen when an action was taken, that blue circles mark the user's clicks, that the blue highlighting is not part of the actual interface, and that Claude's own screenshots will not have the markers.